Amazon Bedrock (bedrock-runtime) offers mid-conversation system messages, meaning `role: "system"` entries placed inside the Messages API `messages` array, on twelve models: Claude Fable 5.2, Claude Mythos 5.2, Claude Fable 5.1, Claude Mythos 5.1, Claude Fable 5, Claude Opus 5.6, Claude Opus 5.5, Claude Opus 5, Claude Opus 4.8, Claude Sonnet 5.6, Claude Sonnet 5.5 and Claude Haiku 5.5. Access is through InvokeModel only, not Converse. Claude Mythos 5 is absent from this platform's list.